**Q: I've seen an NCR draft from the Claude for Manufacturing plugin say "at least 660" instead of just 660. I take it that means the count is a lower bound and not a firm total?**

Yes, it marks a floor. In the plugin's ncr-writeup skill, the suspect quantity on a nonconformance report (NCR) widens when traceability is incomplete. Where the widened number is still only what can be counted, Claude is told to set `qty_suspect_is_minimum` and to write "at least" before the number everywhere it is printed, as in "at least 660." A related rule covers the count of parts found: where the originating record gives no such count, `qty_found` is null and is accompanied by a `qty_found_reason`. A number is never filled in.